**Looking up memory versions in a memory store from TypeScript**

Browsing the memory versions of a store needs the store's ID, and fetching one particular version needs that version's ID as the leading argument. Both are GET requests under /v1/memory_stores/{memory_store_id}/memory_versions, the second with /{memory_version_id} added. The Anthropic TypeScript SDK offers them in beta as `client.beta.memoryStores.memoryVersions.list` and `client.beta.memoryStores.memoryVersions.retrieve`. The comments give each return type, `client` denotes the SDK client, and `params` denotes request parameters.

```ts
// -> BetaManagedAgentsMemoryVersionsPageCursor
client.beta.memoryStores.memoryVersions.list(memoryStoreID, { ...params });
// -> BetaManagedAgentsMemoryVersion
client.beta.memoryStores.memoryVersions.retrieve(memoryVersionID, { ...params });
```